# `<case>.txt` and `<case>.json` compared

In the Anthropic SDK for PHP (GitHub repository anthropics/anthropic-sdk-php), every shared fixture case for the streaming accumulator is a pair of files with the same basename. The accumulator is the code that assembles streamed events into a single message. A pair lives under `ga/` when it covers the `/v1/messages` stream and under `beta/` when it covers the beta stream. The two files play different roles.

| | `<case>.txt` | `<case>.json` |
|---|---|---|
| Role | Input to the test | Expected result |
| Holds | The captured raw HTTP streaming response, verbatim | The expected accumulated message |
| Shape | Status line, response headers, blank line, `text/event-stream` body | Non-streaming shape |

**The text file records the response as it arrived.** It is what `curl -N -D - .../v1/messages` writes to a file, so the status line and headers come before the body. The body consists of `event:`/`data:` frames, with `ping` and `message_stop` among them.

**The JSON file states what must be found afterwards.** Tests assert that it is a deep subset of the message accumulated from the stream, meaning that its contents are checked level by level against the actual message. For an expected object, each key has to be present in the actual value and match recursively. An expected array needs an actual array of the same length, compared element-wise. An expected scalar has to equal its actual counterpart.